# Worked example: formatting a file view for the memory tool

Claude's memory tool is client-side, so the application produces the text for every command. This example builds the response to `view`, the command that shows a directory or a file. Suppose Claude sends this input:

```json
{
  "command": "view",
  "path": "/memories/notes.txt",
  "view_range": [1, 10]
}
```

The `view_range` field asks for lines 1 through 10. It is optional and is meant for text files. Its general form is `[start_line, end_line]`, and an end value of `-1` means "through the last line", so `[5, -1]` covers line 5 onward.

A plain Python function can produce the recommended output:

```python
def format_file_view(path, lines, view_range=None):
    if len(lines) > 999_999:
        return f"File {path} exceeds maximum line limit of 999,999 lines."
    start, end = view_range or (1, -1)
    if end == -1:
        end = len(lines)
    out = [f"Here's the content of {path} with line numbers:"]
    for number, line in enumerate(lines[start - 1:end], start=start):
        out.append(f"{number:>6}\t{line}")
    return "\n".join(out)
```

The function checks size first, because a file with more than 999,999 lines should yield the limit error. It then writes the header and the numbered lines. The format `{number:>6}` right-aligns each number in a 6-character field padded with spaces, a tab follows, and numbering counts the file's first line as 1. For a two-line file, the output is:

```text
Here's the content of /memories/notes.txt with line numbers:
     1	Hello World
     2	This is line two
```

These strings are recommended, not enforced. Claude reads whatever the tool result holds, so an application may word them differently when it needs to.